Shared projects don't exist in Claude Desktop connected to Claude for Government. A team that used a shared project in Claude for Government Web, the web app, has to replace it after moving to the desktop app. The import from the web app doesn't preserve the arrangement either: it copies projects you created, and it can't import projects that other people shared with you.